**Can I pick any Claude model for a dream, and what does that choice affect?**

The `model` you set when creating a dream in Claude Managed Agents is the one that runs the dreaming pipeline, the process that reads a memory store and past sessions and writes a reorganized store. Dreams are in research preview, and only these models are supported:

- Fable: `claude-fable-5-2`, `claude-fable-5-1`, `claude-fable-5`
- Opus: `claude-opus-5-6`, `claude-opus-5-5`, `claude-opus-5`, `claude-opus-4-8`, `claude-opus-4-7`
- Sonnet: `claude-sonnet-5-6`, `claude-sonnet-5-5`, `claude-sonnet-5`, `claude-sonnet-4-6`
- Haiku: `claude-haiku-5-5`

That makes thirteen model IDs, and a model outside the list isn't supported for dreams.